Priya, a QA analyst, is shown a rewritten pricing module with every test passing. She has seen suites before that passed no matter what the code did, so a row of green results doesn't convince her.

The Code Modernization plugin for Claude Code answers this with a canary. A canary is a deliberate one-line break in the new code that must make tests fail. If the tests turn red, they have shown that they are able to fail, so their passing on the unbroken code carries weight.

The plugin's README reports such breaks from its trial runs on public codebases. In the osCommerce rewrite from PHP to Python and FastAPI, two deliberate breaks each turned tests red, and in the AngularJS RealWorld rewrite to React and TypeScript, four did.